A product manager has three jobs on her list today: talk through a pricing idea back and forth, pass along a piece of work she would prefer not to steer at each step, and build a small internal tool. She has been treating all three as the same kind of request.

The Claude desktop app has Chat, Cowork, and Code, which fit different kinds of tasks. The app has three shapes of work: working turn by turn, handing work off, and building software. Her first move is to decide which shape each task calls for. The pricing discussion is turn by turn, the delegated job is a handoff, and the tool is software. Cowork requires a paid plan (Pro, Max, Ultra, Team, or Enterprise). Claude Academy's Claude 101 course teaches how to tell the shapes apart.